**Branching a provisioning job on a bucket's state**

A provisioning job at a coworking-space booking service takes a hand-typed flag that says how far the company's bucket setup has progressed. The job can ask the Admin API for that state.

For customer-owned storage in Enterprise Frontier Safeguards (EFS, in beta), Anthropic's record of your bucket is called an External Storage, and it carries the status. With the Python SDK:

```python
client = anthropic.Anthropic()

storage = client.beta.organization.external_storage.retrieve(
    "estrg_01SDCCSbTxrXDpWc1phhtcfK"
)

print(f"status: {storage.status.type}")
```

The job needs four branches, one for each value of `storage.status.type`: `pending_configuration`, `available`, `active`, and `draining`. The `active` branch shouldn't release real traffic by itself, because that status can show before objects arrive in the bucket.